# Worked example: rotating between packages with Claude Code

Dana works in a monorepo with `packages/api/`, `packages/web/`, and several packages whose names begin with `legacy-`. Each package's owner maintains a `CLAUDE.md` beside the code, which is the situation per-directory files are designed for: conventions kept by the directory's owner and versioned with the code. Such a file loads at launch when Claude Code starts in its directory, and on demand otherwise.

**Monday on the API, Tuesday on the frontend.** Dana's first idea is to edit `claudeMdExcludes`, the setting that stops matching CLAUDE.md files from loading, each morning. That list is static, so it is the wrong tool for daily switching. She runs `claude` from `packages/api/` on Monday and from `packages/web/` on Tuesday.

**Code nobody on the team touches.** The legacy packages are a permanent exclusion, so the team adds a project-level default:

```json
{
  "claudeMdExcludes": [
    "**/packages/legacy-*/**"
  ]
}
```

This skips every package whose name fits the glob, including its rules files.

**One more file, for Dana only.** In her local settings she excludes a single file by its absolute path, `"/home/user/monorepo/legacy/CLAUDE.md"`. Arrays merge across the user, project, local, and managed scopes, so her entry is added to the team's and doesn't replace it.

**A pattern she rejects.** `"**/packages/*/CLAUDE.md"` would leave the root file and remove every package's CLAUDE.md, including the two she relies on.

**A file that stays.** Her organization deploys a managed CLAUDE.md. A pattern matching that file would not skip it, no matter which scope defined the pattern.